**The smoke test and its four readers**

The smoke test in the Claude Cookbook's Python notebook "Multi-agent teams under latency pressure and budgets" checks the wiring of the lead-and-helpers team with one run. `print_summary` prints the answer and each agent's tool calls. `show_first_prompts` prints the first message of the lead and of the first helper. `show_clock_lines` lists the clock lines each agent saw. `show_timeline` shows when helpers were spawned, when they reported and when the answer came.

```python
result = await run_team(QUESTION, latency_pressure=True)
print_summary(result)
show_first_prompts(result)
show_clock_lines(result)
show_timeline(result)
```